# Worked example: Applying Claude Academy's habits to a memo and an analysis

An analyst has to deliver a memo with summary slides and a supporting data analysis. The steps below apply practices that Anthropic described for Claude Academy, its AI education offering, in a post dated August 20, 2026.

**Step 1: Divide the work before opening a conversation.** Anthropic holds that the moments surrounding AI use are just as important as the conversation with an agent, so learners ask first what to delegate and what to keep. Following Anthropic's own examples, the analyst drafts the sensitive parts of the memo personally and leaves the summary slides to AI.

**Step 2: Use Claude for exploration and keep the final checks.** Claude helps with exploratory data analysis, and the analyst does the final checks. This fits "verify in proportion to the stakes," one of the broad mindsets that Anthropic's education team adopted along with "today's AI is the worst AI you'll ever use." The team shifted toward mindsets because AI changes too quickly for feature mastery alone to give lasting fluency. Anthropic noted in August 2026 that a behavior like "describe your audience" mattered less with the newest models, since Claude would ask for that information if it was needed for a high-quality output.

**Step 3: Disclose before sharing.** Claude Academy teaches ethical disclosure of AI use to colleagues, customers, and other stakeholders. The analyst states explicitly how AI was used, for instance: "Claude assembled the summary slides and assisted with exploratory analysis. I wrote the sensitive sections and did the final checks."

**Step 4: Reflect and experiment.** The analyst considers what worked and what to try differently. Claude Academy's use cases, tutorials, and courses encourage practicing with Claude along the way, with exercises that prompt reflection and experimentation.